**Q: What's "interleaved thinking" in the Claude API, and is it a setting I need to switch on?**

Interleaved thinking lets Claude think between tool calls, including after it receives tool results. Without it, Claude follows a tool result with text only and doesn't think again until the next `user` message.

Whether you get it depends on the kind of thinking your request uses. With adaptive thinking, in which Claude determines its thinking allocation dynamically, interleaving is automatic and needs no extra step. With manual extended thinking, support varies by model, so confirm that the specific Claude model you call supports interleaving before you design a multi-step agent around it.